**Keeping scan reports out of commits and packages, or committing them on purpose**

An accidental `git add` won't commit a Claude Security plugin report, because the report directory holds a `.gitignore` of its own. Packaging and deployment are different: certain tools ignore that file, so take report directories out of the tree for the duration. Committing a report deliberately, for an audit trail, means removing the directory's `.gitignore` first and then committing the directory. The directory is `CLAUDE-SECURITY-<timestamp>/`, and a scan in Claude Code changes nothing else in your checkout.